**Message Batches and the customers-only limit**

Message Batches can't be used at all by an organization that Anthropic has limited to billing customers. That limit, part of Claude Platform linked billing (beta), means that the organization can't pay for requests itself. When such an organization tries to create a batch, the Claude API returns `403 permission_error`, and the response has no error code.